Remember, a Claude Code plugin that stores sessions as tiered daily logs, has a stated running cost. Its Claude marketplace listing says: "Typical cost is less than $0.01 per session save." The figure is described as typical, and the unit is a single save of a session. Saved sessions are compressed through Claude Haiku.